**Questions and answers on React Spectrum (S2) in the Claude marketplace**

*What is React Spectrum (S2)?*
It is a plugin that appears in the Claude marketplace on claude.com. The listing presents it as a way to build apps with React Spectrum, the component library from Adobe.

*Which documentation does the plugin rely on?*
According to the listing, it "Uses the React Spectrum documentation content available at https://react-spectrum.adobe.com."

*How many tools come with it, and what are they called?*
There are six. In the order that the marketplace page gives them, they are:

```
list_s2_pages
get_s2_page_info
get_s2_page
search_s2_icons
search_s2_illustrations
get_style_macro_property_values
```

*Is there a pattern in those names?*
Each name begins with a verb. One starts with `list`, two start with `search` and three start with `get`. The two `search` tools are for icons and illustrations, while the `get` tools are named for page info, pages and style macro property values.

*Do icons and illustrations share one search tool?*
No. The React Spectrum (S2) plugin lists `search_s2_icons` and `search_s2_illustrations` as separate tools.

*Whose library is it, and where is the plugin listed?*
The component library is Adobe's, and its documentation content is at https://react-spectrum.adobe.com. The plugin's listing is on claude.com, at https://claude.com/marketplace/plugins/react-spectrum-s2.